Nadia writes grant proposals for a small river-conservation charity. She does most of her drafting with Claude and wants the claims in her proposals to rest on studies that passed peer review. She wonders whether anything can link the assistant she already uses to that kind of research.

Consensus does this. It is a connector, an add-on that links Claude to an outside service, and it appears in the Claude marketplace under the tagline "Explore scientific research". Its job is to connect Claude to peer-reviewed scientific literature, which is the body of work Nadia wants her proposals to draw on. To set it up, she opens the Consensus listing in the Claude marketplace and selects "Add to Claude". She can then ask her research questions in plain language.